**I've used Anthropic's client SDK for months and never touched a version setting. Now I'm writing raw HTTP calls to the Claude API from a small shell script. Is there anything the SDK was adding that I need to add myself?**

There is at least one thing: the `anthropic-version` request header. The Claude API requires it on every request, and its value names the API version you are calling, written as a date. Anthropic's client SDKs set this header for you, which explains why you never saw it.

Once you build the HTTP request yourself, including it becomes your job:

```
anthropic-version: 2026-10-21
```

Put the header on each call the script makes. Any code that still goes through a client SDK needs no change, because the SDK keeps setting the header there.